**Q: I found that my `~/.bashrc` is actually a folder, and I hear a newer Claude Code handles that. So I just run `claude update`, right?**

Not on your current version. Before v2.1.214, a directory at a scanned shell configuration path such as `~/.bashrc` hangs `claude update` as well as `claude doctor`, so the update command would freeze too. You have two ways out. One is to move the directory aside. The other is to reach v2.1.214 or later by running the install script again, which on macOS and Linux is:

```bash
curl -fsSL https://claude.ai/install.sh | bash
```

Afterward, `claude --version` shows which version the rerun installed.